**Q: I've spent all afternoon on my first Zoom integration, and my webhook check keeps ending in a 401 with "Invalid signature." What usually causes that?**

The webhooks troubleshooting guide in the Zoom plugin for Claude, found in Anthropic's knowledge-work-plugins repository, lists three common causes:

1. You are computing the HMAC, the keyed hash behind the signature, over a re-serialized body. Its whitespace or key order can differ from what Zoom sent.
2. You are using the wrong secret. The webhook secret and the OAuth secret are different values and can get mixed up.
3. You are not including the prefix exactly in this form:

```
v0:{timestamp}:{body}
```

For the first cause, the guide's fix is to verify against the exact raw request body bytes, captured before JSON parsing.